"Can it detect the change you're after?" is the name of a group of four checks on an eval (a scored set of test cases) that compares Claude API prompts, models or configurations. First, the noise floor must be small enough for the decision. Second, any train and test sets must be drawn from the same population. Third, the mechanism the score depends on, such as a tool or memory store, must be wired in. Fourth, the headline number must recompute from the raw per-case rows.